The gtm-tracking-implementation skill, part of the HireOtto Marketing Skills plugin in the Claude marketplace, plans and implements requested tracking changes in Google Tag Manager (GTM). It works in an explicit unpublished GTM workspace. To make the changes it uses native entity tools, the existing configuration, dependency-aware validation and read-back.